**Both External sharing and outside email invitations are on in our Claude org, yet one artifact refuses to leave. I figured it's because it uses connected apps?**

Connected apps aren't the reason. On Claude Team and Enterprise plans, two kinds of artifacts stay inside the organization even with External sharing and Email invitations outside your organization turned on:

- Artifacts that connect to other websites
- Artifacts with an uploaded file that is still being checked or didn't pass the check

See whether your artifact fits either description. Other artifacts, including docs and artifacts that use connected apps or ask Claude questions, can leave the organization when these two settings allow it.